**Worked example: pricing an eval run for a Claude application**

A developer has an eval of 200 cases, each an input that a runner script sends through a Claude-powered support bot. Before the full run, the team lead asks what it will cost.

The quick answer would be to guess a token count per case and multiply by 200. Token guesses, however, are routinely off by 3-10×, which is too wide a range to approve spending on. The estimate needs at least one measured run behind it.

1. **Run a pilot.** Once the lead approves the first paid call, the developer runs 10 of the cases through the runner. The runner invokes the bot's actual entry point, since a Claude call reconstructed in the eval script would silently depart from production behavior.
2. **Read `usage`.** This field records the tokens each call consumed, and the developer takes it from the pilot's rows.
3. **Check the rows.** Every metric on all 10 rows should be present and plausible before any figure is passed along. Suppose `cost_usd` reads `$0.00` throughout. That points to a runner bug, perhaps a lookup that failed silently, and multiplying it would report the eval as free. The developer stops, fixes the runner and repeats the pilot.
4. **Multiply.** The full set is 20 times the pilot's size, so the estimate is the pilot's measured usage, and the cost derived from it, times 20.

A colleague suggests skipping the pilot and surveying historical logs for typical token counts. The developer declines, because the pilot is the proper basis for the multiplication and a log survey is not.